The Compliance API's remote session list, which Claude Enterprise organizations use to enumerate sessions that run in the cloud, has a gap for scheduled work. It does not return most runs of Claude Code cloud scheduled tasks. Cloud runs of Cowork scheduled tasks are handled differently and do appear in the list.